`client.beta.sessions.threads.events` groups two Python and TypeScript SDK methods for a session thread, the per-subagent event stream in a multiagent Claude Managed Agents (beta) session. Its `list` method is ListThreadEvents, which returns the thread's past events with pagination. Its `stream` method is StreamThreadEvents, which streams the thread via SSE.

```
client.beta.sessions.threads.events.list
GET /v1/sessions/{session_id}/threads/{thread_id}/events

client.beta.sessions.threads.events.stream
GET /v1/sessions/{session_id}/threads/{thread_id}/stream
```